A small game studio is launching its first online title, and Devon, its only backend developer, needs a chain of people to alert when the servers fail.

The PagerDuty REST API builds that chain as an escalation policy. The pagerduty-api skill in Anthropic's claude-tag-plugins repository documents creating one with `POST /escalation_policies`:

```json
{"escalation_policy":{"type":"escalation_policy","name":"<name>","num_loops":2,"escalation_rules":[{"escalation_delay_in_minutes":10,"targets":[{"id":"<id>","type":"schedule_reference"}]}]}}
```

A target is either a schedule (`schedule_reference`) or a user (`user_reference`), so Devon can point a rule at a rotation or at one named colleague.

To check what already exists, `GET /escalation_policies` lists policies and accepts `query`, `user_ids[]`, `team_ids[]`, `sort_by` and `include[]`, whose values are `services`, `teams` and `targets`. Once he has a policy's ID, `GET/PUT/DELETE /escalation_policies/{id}` reads, updates or deletes it.